Most candidate patterns are not expected to end up as deterministic detector proposals in Anthropic's anthropics/healthcare fraud-detection skill. The reason given in PROPOSE-DETECTORS.md is that each one must clear every test in a list of five, and failing any single test rules it out. In order, they cover determinism, citation, a false-positive sweep, non-duplication and reference availability, and the file calls them scrutiny gates.